**Q: My plan marks one of our subagents as `fold`. What does Anthropic's single-agent-loop-kit actually do to it?**

A: Step 3 of the kit's skill, in `skill/steps/03-fold.md`, handles any row whose verdict is `fold`. Folding means absorbing a specialist subagent into the main agent, and three things change. The subagent's knowledge is rewritten as a skill, a set of instructions the main agent loads when it needs them. Its API calls become tools that the main agent calls directly. Its route, the path by which the router used to send work to it, goes away. If several rows share that verdict, the step takes them one subagent at a time. The kit is a reference implementation for moving a router-and-subagents system toward one agent loop, and it is not maintained.